**Which Claude Tag API errors are specific to editing a Bundle, and what status should I catch?**

Catch status `400`. The group called Bundle errors arises from requests that change a Bundle's instructions, repositories, plugins, credentials, or domain entries. It has four codes, which you read from `error.details.error_code`:

- `bundle_on_call`: the Bundle belongs to your organization's on-call setup.
- `bundle_attachment_not_supported`: the Bundle has an attachment that the API doesn't support editing.
- `cmek_operation_unsupported`: your organization uses customer-managed encryption keys (CMEK).
- `cmek_not_ruled_out`: your organization uses CMEK, is approved for it, or has a setup in which Anthropic can't rule it out.

Repository errors and plugin errors also have status `400`, so the status alone won't identify the cause. The Claude Tag API is in beta and limited to Claude Enterprise organizations.